Listing keys and updating keys are the two jobs that the API keys resource of the Claude Admin API covers, through operations named `list` and `update`. A periodic key review can run from the terminal with `ant beta:organization:api-keys`, whose `--limit` flag caps the results, or from Python with `client.beta.organization.api_keys`. Code on API version `2026-10-21` reads `scope` where it once read `workspace_id`. Both tools call the REST path `/v1/organizations/api_keys`.

```bash
ant beta:organization:api-keys list --limit 10
```